While refactoring a bicycle-repair chatbot, a developer merged every Claude request option into one template: a list of backup models in `fallbacks`, `resumption` switched on for Resumable Messages, and a slot for the token that a refusal hands back.

That template mixes options that can't travel together. The token belongs to fallback credit, a Messages API beta (`fallback-credit-2026-07-01`) that lowers the cost of retrying a refused request on another model. Two rules limit it:

- A retry that sends `fallback_credit_token` can't set `fallbacks`.
- A request that turns on `resumption` can't send `fallback_credit_token`.

The fix is to choose one path per request. A hand-written retry sends the token and leaves out both other fields. If no custom logic is needed, server-side fallback or client-side fallback applies the credit automatically. With Resumable Messages, the resumption token gives the same credit when retrying on another model.